**In the Cookbook recipe with Haiku sub-agents, what happens if one of the PDF links gives an error status? I assumed the whole batch would stop.**

A non-200 status doesn't stop it. The Claude Cookbook recipe "Using Haiku as a sub-agent" downloads its PDFs concurrently in Python with `ThreadPoolExecutor`. On any status other than 200, `download_pdf` prints a message and returns `None`, and those entries are filtered out of `pdf_paths` afterward. Here `pdf_urls` lists the PDF links and `folder` is the save directory:

```python
def download_pdf(url, folder):
    response = requests.get(url, timeout=60)
    if response.status_code == 200:
        file_name = os.path.join(folder, url.split("/")[-1])
        with open(file_name, "wb") as file:
            file.write(response.content)
        return file_name
    else:
        print(f"Failed to download PDF from {url}")
        return None

with ThreadPoolExecutor() as executor:
    pdf_paths = list(executor.map(download_pdf, pdf_urls, [folder] * len(pdf_urls)))

pdf_paths = [path for path in pdf_paths if path is not None]
```